Farid built a counter labelled "credentials handed out" that adds one for every successful federated sign-in. A colleague points out that the label may overstate things for attempts coming from their OAuth app.

The colleague is right. The counter reads `platform_federated_authentication` activities from the Claude Compliance API (`GET /v1/compliance/activities`), where `status.outcome` reports whether the token exchange succeeded or was denied. For an OAuth app's attempt, though, an outcome of "success" means that the app authenticated. It does not mean that credentials were issued.

Farid should separate those entries, which he can recognise by `event_data.oauth_app_id`, the field naming the OAuth app the caller asked to authenticate as. Successful ones belong under a label such as "app authenticated". His code also needs to tolerate a missing `status`, since that object is optional and may be null.